The Lusha plugin for Claude charges Lusha credits when a user reveals a contact, and it shows the cost of each reveal before a credit is spent. Lusha's Claude marketplace listing also sets a limit on what the plugin does: Lusha does not send messages, and it does not add anyone to sequences.